**Q: What's the outline of AI Fluency for Scientists?**

This beta course on Claude Academy is organized into six sections, in this order:

1. Lay the groundwork
2. Give AI the context and goals it needs
3. Build good habits for working with AI
4. Learn to work agentically
5. Find the edge of Claude's evolving capabilities
6. Set benchmarks for the progress that matters to you

The sequence begins with planning how to collaborate and what data to share, moves through lasting context and seven working habits, then covers handing over whole workflows. It closes with testing how far AI can go today and building your own benchmark for new models.